**Moving from Microsoft Foundry to Google Cloud: do declines still come back as refusals?**

An application that reaches Claude through Microsoft Foundry and later adds Claude Models on Google Cloud still needs to check for declined requests. Both Google Cloud versions, Anthropic managed and Google managed, support the feature as stable, and so does Foundry. The remaining stable platforms are Amazon Bedrock, Amazon Bedrock (bedrock-runtime), Claude Platform on AWS, and the Claude API itself, which brings the count to seven. The feature is called refusal responses: a safety classifier's decline delivered with status 200 and `stop_reason: "refusal"`.